To avoid storing duplicates, a car-wash franchise's scheduling-code agent filters its message list before each call and keeps only the latest reminder. The agent uses Claude Fable 5.1, and the reminders are turn-scoped system messages (beta, header `mid-conversation-system-clear-at-2026-08-21`): `role: "system"` entries marked `clear_at: "next_user_message"`.

That filter causes harm. Removing an old copy, or changing its text, counts as an edit to earlier turns, and it invalidates the thinking blocks that came after that copy. The filter also saves nothing, because the Claude API already clears earlier copies once a later user message exists; the model doesn't see them and they cost no input tokens.

The fix is to drop the filter and only ever append. In Python, after each round of tool results, with `reminder` holding the text:

```python
messages.append(
    {"role": "system", "content": reminder, "clear_at": "next_user_message"}
)
```